A content designer at a bike-sharing startup has just finished launch graphics with Claude. He opens a blank document and starts typing out the steps by hand so that he can follow them again.

Claude can write those steps itself as a skill, a repeatable process that Claude follows. He stays in the same chat where the design was made, because Claude turns that conversation into the skill, and sends a message like this:

```
Turn the process we followed for this design into a skill called launch-design-process. For any launch I name, it should lay out the artboards I ask for to our brand guidelines, and use the approved quotes, numbers, and product lines word for word. It should cite where each one came from, apply the corrections I gave you in this chat, and list any wording that is its own.
```

When Claude finishes, he saves the skill.